After moving his screenplay-revision app from an earlier Claude model to a Claude 4 model, a developer reviews the `tools` array and finds `text_editor_20250124`, the entry that lets Claude change script files. He isn't sure whether the newer date is an optional upgrade.

For the text editor tool on the Claude API, versions are model-keyed, so the model he targets decides the `type`:

- `text_editor_20250728` is for Claude 4 and later models.
- `text_editor_20250124` is for earlier models.

His migrated app should therefore declare `text_editor_20250728`. This differs from tools such as web search, where the choice of version depends on which capability is needed. Neither text editor version requires a beta header, and both are client tools: Anthropic defines the schema, and his application performs the edits to the script files.